**`--load-scenario <file>` in the MCP Inspector**

`--load-scenario <file>` runs a weighted mix of `tools/call`, `resources/read` and `prompts/get` steps over the same connections and bounds, since real traffic is rarely one tool with fixed arguments.

```bash
mcp-inspector --cli <server> --method tools/call \
  --load --load-scenario scenario.json --load-duration 30 --load-concurrency 20
```

The flag replaces `--tool-name`, `--tool-arg`, `--tool-args-json` and `--tool-metadata`, and combining it with any of them is refused. `--method tools/call` must still be given, because it selects the load mode.